To see programmatic tool calling at work, take a compliance check on the budgets of 20 employees. With this Claude API feature, Claude writes one script that runs in a code execution container, performs all 20 lookups, filters the results and returns only the people who exceeded their limits. The traditional approach would take 20 separate model round trips and pull thousands of expense line items into context. What Claude must reason over drops from hundreds of kilobytes to a few lines.